The initiating-coverage skill's report template, found in the equity-research plugin of Anthropic's anthropics/financial-services repository, includes formatting guidance that it labels critical. One rule is "MAXIMUM DENSITY": every page of the initiation report should be packed with information, with text, charts and tables interspersed throughout. Another is "NO ORPHANED SECTIONS", which the template defines as never having a section header alone or a single chart on its own page.